An engineering manager set Jira so that developers must confirm each action Claude takes. One developer then reports that a Jira tool ran with no prompt during a local Claude Code session in Claude Desktop.

The manager had chosen "Always ask" in the connector permissions of a Claude Enterprise custom role. That level keeps every tool available, has members confirm each call, and removes "Always allow" from their personal approval menu for those tools. It has an exception: it adds no confirmation in Claude Code sessions in Claude Desktop that run locally or over SSH.

In those sessions, Claude Code's own permission mode and saved rules decide, so a tool can run without asking, unless the organization-wide tool policy is also "Always ask." That per-tool policy is set under Organization settings > Connectors.